**Turning a generic migration process into a repo-specific plan**

A six-step process only becomes usable once it refers to real paths and real units of work. Anthropic's Claude Code Migration Kit gets there by having Claude map every step to the kit prompt that runs it and complete that prompt's blanks from the repository. Some analysis is impossible under read-only rules, and there Claude supplies the completed prompt instead of speculating. Any cost must show its arithmetic, units of work × per-unit estimate, or else read "unknown." All of this is specified in `prompts/00-feasibility.md`.